Priya maintains the firmware for a line of greenhouse sensors, and she is tired of selecting forty lines of compiler errors, copying them and pasting them into a chat every time a build breaks. She wants to know whether that step is still needed.

Anthropic's Claude changelog entry of December 13, 2026, titled "Ask about your VS Code terminal," says it isn't. Users of Claude's VS Code extension can now ask Claude why a build failed without copying the terminal output into the prompt. The extension lets them ask about recent commands run in VS Code's integrated terminal, along with the output of those commands. When Priya's build fails there, she can put the question to Claude directly. The feature is not available in some setups, including third-party providers or with telemetry turned off.